The Meridian eval, built for a fictional engineering consultancy in Claude Academy's Introduction to Evals course, uses 50 cases, each an input with its expected answer. Thirty are typical reports, 10 cover several projects, and 10 are missing-risk cases, meaning reports with no risk section. Teams often assume an eval needs hundreds of cases, but a set of 20 to 50 simple ones is a great start.